`evaluate` produces the verdict in the Python content moderation pipeline of the Claude Cookbook guide "Content policy enforcement with Claude". It is a plain function call taking the active rules, the fields Claude extracted, and a context dict that describes the placement. Calling `.explain()` on the result gives the decision, names the policy clause of each fired rule, shows expected versus actual for every assertion, and lists the rules that were out of scope.

```python
evaluate(
    active["rules"],
    fields,
    {"country": "US", "state": "NJ", "channel": "display", "advertiser_tier": "managed"},
).explain()
```